Anthropic's `k12-lesson-plan-creation` skill, which builds classroom-ready lesson plans for Claude for Teachers, includes a Design canvas guide called `claude-artifact.md` with two rules about type size on printed pages. Body text must be at least 12 point. A label placed on a writing space, the area where a student puts an answer, must be the same size as the question that the space answers.